A university lab's IT technician, Marguerite, installed a policy file on each researcher's workstation to restrict which Claude models they can pick. It seemed to hold for some Cowork tasks and not for others, even on the same computer.

The deciding factor is where the session runs. Cowork is the agentic-work tab in the Claude Desktop app, and its sessions run on Claude Code. A Claude Code managed settings file, such as one holding the `availableModels` allowlist, applies to a Cowork session when the file is present where that session runs. Remote Cowork sessions run on Anthropic-managed VMs, and a file deployed to a device is not present there.

Marguerite can rely on her workstation file only for sessions that run where she deployed it. Redeploying or editing the file on the workstations won't affect a remote Cowork session, even if a researcher started it from a managed machine.